**At which points can I safely regenerate `system` and `tools` with preserved thinking on the Claude API?**

There are three declared boundaries: a new conversation, a user-invoked reset, and a request after compaction that sends no thinking blocks. Elsewhere, replay the stored text, because the prefix check requires everything before a replayed `thinking` block to be unchanged.

A model switch is not on the list. If a re-render triggered by a switch persists into later requests on the model that minted the blocks, the check breaks. A fixed prompt per model can break it too, when one model that runs the check reads blocks from another that runs it. As observed on 2026-12-16 on the Claude API in `"error"` mode, such a switch from Claude Sonnet 5.5 to Claude Opus 5.5 returned a 400.